**Code review: adding attachments to a Claude connector**

A pull request for a remote MCP server in Claude's Connectors Directory adds uploads with the experimental `io.modelcontextprotocol/files` extension (MCP revision 2026-07-28). It edits `create_note`, a tool that people already use. This is the flawed version, with the file object's `properties` and `required` left out for space:

```json
{
  "name": "create_note",
  "annotations": { "readOnlyHint": false },
  "inputSchema": {
    "type": "object",
    "x-mcp-file": { "accept": ["application/pdf"], "maxSize": 52428800 },
    "anyOf": [{ "required": ["text"] }, { "required": ["file"] }],
    "properties": {
      "text": { "type": "string" },
      "file": { "type": "object" }
    }
  }
}
```

**Comment 1: create a separate tool.** Clients that lack the extension can't reliably fill a file argument, which is an argument that takes a user's file. Adding one to `create_note` can break it. Leave that tool alone and add a new one, such as `attach_file`.

**Comment 2: the marker is misplaced.** `x-mcp-file` belongs in the object schema of the top-level argument, so it should move inside `file`.

**Comment 3: clear the root.** Neither `x-mcp-file` nor `anyOf` should be at the root of `inputSchema`, and the same goes for `allOf` and `oneOf`. Any of them can keep calls from reaching the server. Avoid swapping in `patternProperties`, since other root keywords of that kind can stop file transfers.

**Comment 4: finish the annotations.** A tool that saves a file should carry all three values:

```json
{ "title": "Attach file", "readOnlyHint": false, "destructiveHint": true }
```

**Comment 5: validate in the handler.** Check the arguments of every call in the server's own code, and confirm that the validator accepts the `x-mcp-file` keyword.

**Comment 6: drop the follow-up question.** The PR description plans an input request that asks the user which note to use. A tool that moves a file shouldn't return an input request.